The Drafts tag of the Zoom Mail API holds six operations, as listed in the Mail reference of the Zoom plugin for Claude. The `/drafts` collection lists and creates drafts, `/drafts/send` sends one out, and `/drafts/{draftId}` gets, updates or deletes a specified draft.

```
GET    /emails/mailboxes/{email}/drafts            list_draft_emails
POST   /emails/mailboxes/{email}/drafts            create_draft_email
POST   /emails/mailboxes/{email}/drafts/send       send_draft_email
GET    /emails/mailboxes/{email}/drafts/{draftId}  get_draft_email
PUT    /emails/mailboxes/{email}/drafts/{draftId}  update_draft_email
DELETE /emails/mailboxes/{email}/drafts/{draftId}  delete_draft_email
```